**`install-agent-sandbox.sh`: when and how to run it**

`install-agent-sandbox.sh` installs the Agent Sandbox controller that self-hosted Claude Managed Agents sandboxes need on every Kubernetes cluster except GKE, which has an add-on for it. A cluster administrator runs it once, before installing the `cma-sandboxes` chart, from a checkout of the anthropics/anthropic-cli repository at `sandboxes-v<version>`, the tag of the sandboxes release being installed:

```sh
sh sandboxes/kubernetes/install-agent-sandbox.sh --context CONTEXT
```